# Code review: new Claude Code skills in a project repository

A pull request adds these entries to a repository whose team uses Claude Code. Each folder under `.claude/skills/` is meant to be a skill, a `SKILL.md` file of instructions for Claude.

```text
.claude/skills/Synced/SKILL.md
.claude/skills/anthropic-skills/SKILL.md
.claude/skills/review<ui>/SKILL.md
.claude/skills/release -> ../../tools/release-skill
.claude/commands/deploy.md
```

**`Synced`: rename.** Claude Code keeps skills downloaded from claude.ai in `~/.claude/skills/synced/`, so the name is reserved in any capitalization. A skill you author under it is skipped in the enterprise, personal, and project locations. The capital S does not help.

**`anthropic-skills`: rename.** Outside a plugin, Claude Code won't load a skill folder or command file named `anthropic-skills`, or one whose name starts with `anthropic-skills:`.

**`review<ui>`: rename.** Outside a plugin, a skill folder with a character such as `<` in its name doesn't load. A zero-width space has the same effect, so retype any name that was pasted from elsewhere.

**`release`: approved.** In the enterprise, personal, or project location, a skill entry may be a symlink to a directory elsewhere on disk. Claude Code reads `SKILL.md` from the target, and if several locations point at that target, the skill loads once. Plugin skills treat symlinks differently, so revisit this link if the skill moves into a plugin.

**`deploy.md`: works, but consider a skill.** A Markdown file in `.claude/commands/` is the older format and still runs. It accepts the same frontmatter as a skill apart from `name` and `paths`. Since this file is new, `.claude/skills/deploy/SKILL.md` is the preferred form, because skills can also carry supporting files.